**Customers who give up on the spinner**

Priya built a chat helper for a garden center's website. Shoppers ask how to revive a wilting fern, watch a loading wheel turn, and close the tab before any advice shows up.

Her problem is common in chat applications built on the Claude API: a response can take 10-30 seconds to generate. The feature that addresses it is response streaming, which delivers text chunk by chunk as Claude generates it. Shoppers see the answer forming in place of a spinner, so the chat feels much more responsive.

In the Claude Python SDK, Priya adds `stream=True` to her `messages.create` call. Here `client` is her SDK client, `model` holds the model name and `messages` holds the conversation:

```python
stream = client.messages.create(
    model=model,
    max_tokens=1000,
    messages=messages,
    stream=True
)

for event in stream:
    print(event)
```